# How to keep Claude Code working until the requested tasks are finished

Whether a list of tasks is complete is a judgment call, so this job suits a prompt-based hook. Such a hook has `type: "prompt"` and, instead of executing a shell command, sends your prompt along with the hook's input data to a Claude model that answers with a JSON decision.

**1. Add the hook.** Put it on the `Stop` event in a settings file:

```json
{
  "hooks": {
    "Stop": [
      {
        "hooks": [
          {
            "type": "prompt",
            "prompt": "Check if all tasks are complete. If not, respond with {\"ok\": false, \"reason\": \"what remains to be done\"}."
          }
        ]
      }
    ]
  }
}
```

**2. Confirm that it loaded.** If Claude Code was running during the edit, its file watcher normally notices the change without further action. Type `/hooks` to see your hooks arranged by event and find the new one under `Stop`.

**3. Know the outcomes.** When some tasks remain and the model answers `"ok": false`, Claude Code hands the `reason` to Claude and work continues. There is one way out of that path: a response that also includes `"impossible": true` declares that the condition can never be met, so Claude Code permits the stop and ends the turn. The `SubagentStop` event follows the same rules.

**4. Adjust the evaluator if needed.** Add a `model` field to the handler to name a different model when the check needs more capability.